**Additional headers** and **Request headers** are where you add headers in the form of Claude's **Add custom connector** dialog that shows Sign-in or Authentication choices. With **API key** chosen, you enter the key, pick the header Claude sends it in, and put any other headers under **Additional headers**. With another option chosen, headers go under **Request headers**. Open **Advanced** if neither one is visible. When **API key** is among the choices, selecting **No sign-in** hides the headers.